**Q: If I pass `--model` to `claude plugin eval`, I assume that same model also grades the answers?**

No, the two roles have separate options in Claude Code's `claude plugin eval` command (v2.1.269 or later).

`--model <model>` picks the model for the agent under test, the one that works through each eval case. When you omit it, Claude Code uses the case's own `model` value, then `ANTHROPIC_MODEL` if that is set, and otherwise Claude Code's default model.

`--judge-model <model>` picks the model for `llm` and `baseline` graders. Its default is the model that Claude Code uses for background tasks.

```bash
claude plugin eval --model <model> --judge-model <model>
```

To control both the tested agent and the grading, set both flags.